# Design note: permissions for an overnight coding agent

**Context.** An agent on Claude Managed Agents (beta) edits files, runs commands and reads tickets through an MCP server for hours with nobody watching. It takes no end-user text. Each tool needs a `permission_policy`.

**Main policy: `auto`.** No person can approve every call in a run this long, so the server checks each call and can allow it, deny it, or pause it for approval. We pair `auto` with four other controls: limited networking, a key with narrow permissions, a budget, and an alert on idle sessions. `auto` gives no guarantee of human review. Any tool whose calls a person has to see first goes on `always_ask`.

**Built-in tools.** `read`, `glob` and `grep` alter nothing, so they get `always_allow`. `bash`, `write` and `edit` get `auto` explicitly, because the agent toolset would otherwise default to `always_allow` and run each call without approval. We would move any of the three to `always_ask` if it could make irreversible changes outside the sandbox, and we would do so for `bash` if we began relaying end-user text.

**MCP toolset.** Its `default_config` carries `always_ask`, and each reviewed tool gets `auto` in `configs`. A data-changing tool whose outside effects cannot be undone keeps `always_ask`. If the server gains a new tool, that tool waits for approval until we give it a policy.

**Paused calls.** A session paused for approval waits indefinitely. We therefore run a client that either answers paused calls or interrupts the session. With async tools, one waiting call does not halt the agent's other work.

**Rejected alternative.** A client that approves everything automatically would keep runs moving, but allowing every call without showing it to a person amounts to `always_allow`.